**If Anthropic turns down my attach request over approval, is there anything to roll back?**

*We're in the Enterprise Frontier Safeguards beta, pointing a workspace at our own bucket through the Admin API. I'm worried about cleanup after a refusal.*

No cleanup is needed. The attach request has two errors about Anthropic's approval for customer-owned storage, and neither changes anything. Both appear in `error.details.error_code`:

- `grant_required`, with a 400 status
- `authorization_check_unavailable`, with a 503 status

The approval itself comes in two scopes: Anthropic can give it to your entire organization or limit it to chosen workspaces. With the narrower scope, an attach aimed at a workspace outside the approved set returns `grant_required`, while the 503 code means only that the approval couldn't be checked just then.